Ben, a freelance web developer, recalls that Claude Code had written up a few problem reports for him that he never got around to sending. The queue where they used to wait is gone, and he wants the text back.

Claude-drafted feedback was removed from Claude Code on December 7, 2026, but unsent drafts remain on disk as JSON files in `~/.claude/feedback/drafts/`. Ben can open them there, then run `/feedback` at the Claude Code prompt and write the report himself, using the old text as notes.

He should copy out what he wants soon. Claude Code's automatic cleanup can delete a draft once 30 days have passed since it was last saved. If his `cleanupPeriodDays` setting is shorter than that, deletion can come sooner.